It is earnings season, and a corporate strategy manager at a software firm wants to see what three public competitors reported, what they forecast, and how their adjusted numbers compare with the official ones in their regulatory documents.

Among the data that the Financial Datasets plugin gives Claude, its marketplace listing names primary-source SEC filings, earnings and operating KPIs (key performance indicators). The plugin includes six tools in this area:

```
get_filings
get_filing_items
get_earnings
get_kpi_guidance
get_kpi_metrics
get_kpi_non_gaap
```

`get_filings` and `get_filing_items` are named for filings, `get_earnings` for earnings, and the three `get_kpi_` tools for guidance, metrics and non-GAAP figures. The manager adds Financial Datasets from its page, claude.com/marketplace/plugins/financial-datasets, using "Add to Claude".